**The network team sent me a bundle with several certificates for our intercepting proxy. What file does the MCP tunnel image build want?**

It wants one certificate authority (CA) only. To add a TLS-intercepting forward proxy's CA to a Claude Enterprise MCP tunnel image (`tunnel-gateway` or `tunnel-client`), use your network team's copy of the proxy's root CA certificate. Start with an empty directory and save the certificate there in PEM format under the name `forward-proxy-ca.crt`.

The file must hold no private key and no other CA, so don't drop the whole bundle in. The Dockerfile for the build goes in that same directory and copies the file by that name.